# Auditing how a Claude Messages API app gains outside capabilities

Web tools, MCP servers and Agent Skills extend Claude in different ways and carry different retention ratings. These steps show which ones stay inside a zero data retention arrangement (Legacy ZDR, or the beta EFS ZDR on `api.anthropic.com`) or HIPAA readiness.

1. **Search for `mcp_servers`, `skills`, `/v1/skills` and `/v1/tunnels`.** The MCP connector, Agent Skills and MCP tunnels (a research preview) qualify for neither ZDR nor HIPAA readiness. Standard policy governs retention of skill data and MCP connector data.

2. **Note each web tool's version.** Starting at `web_search_20260209` and `web_fetch_20260209`, the tools use dynamic filtering, which relies on code execution. By default that removes web search from Legacy ZDR, EFS ZDR and HIPAA readiness, and removes web fetch from both kinds of ZDR.

3. **Disable dynamic filtering where eligibility should hold.** Set this field on each tool:

   ```json
   "allowed_callers": ["direct"]
   ```

4. **Record the rating per tool.** Without dynamic filtering, `web_search` is eligible for ZDR and HIPAA readiness. `web_fetch` is eligible for ZDR and remains ineligible for HIPAA readiness.

5. **Account for third parties.** When web fetch retrieves a page, the website's publisher might retain request data, such as the fetched URL and request metadata, under its own policies.

6. **Don't treat success as a pass.** The API can't be relied on to block an ineligible feature. Under ZDR, data handled by such a feature falls outside your arrangement and follows that feature's documented retention policy. Under HIPAA readiness, protected health information must not go through it.

With a Covered Model, which requires 30-day retention by default, Legacy ZDR eligibility holds only if your organization qualifies to use that model under it.